Every spring a seed supplier retires hundreds of variety codes, and sales staff keep pasting the old ones into Claude. The company's developer has a nightly report that spots them a day late. She wants her own lookup service to say yes or no first.

Inference hooks fit, provided the supplier is a Claude Enterprise organization, because the feature is available only there. They work as a verdict round trip. The content chosen for checking, by default prompts and tool calls, goes to an AI security server that the organization picks. It is held until that server answers allow or deny, and Claude processes it only afterward.

An Owner or Primary owner turns on **Allow for your organization** under **Data and privacy** in claude.ai. A deny blocks only when **Enforce verdicts** is on and **Mode** is **Allow the request** or **Block the request**. In **Shadow mode** it blocks nothing.